`DEBUG` is the value to give `TF_LOG_PROVIDER` when you troubleshoot the Anthropic Terraform provider (`anthropics/anthropic`). At that setting the provider logs every request and every response, and this command collects the log of an apply in a file named `provider.log`:

```bash
TF_LOG_PROVIDER=DEBUG terraform apply 2> provider.log
```

The file is only partly redacted. The provider masks its own credentials and fields that the schema marks as sensitive, but a secret can survive elsewhere, for example in an error message. Read `provider.log` before you share it.